# On-call runbook: web search error codes in the Claude Messages API

**Where to look.** Status-code dashboards stay green when Claude's web search tool fails, because the Claude API reports tool errors within a 200 response. Open the response body and find the `web_search_tool_result` block:

```json
{
  "type": "web_search_tool_result",
  "tool_use_id": "srvtoolu_a93jad",
  "content": {
    "type": "web_search_tool_result_error",
    "error_code": "max_uses_exceeded"
  }
}
```

Read `error_code` and go to the matching group.

**Group 1: searching too much**

| Code | Meaning |
|---|---|
| `too_many_requests` | The rate limit was exceeded. |
| `max_uses_exceeded` | Claude went past the maximum number of web search tool uses. |

For `max_uses_exceeded`, check the `max_uses` value on the tool definition, which limits searches in a single turn. Failed searches count against it. Single-fact queries typically take 1–3 searches, and comparative or multientity research can take 10 or more.

**Group 2: a faulty search request**

| Code | Meaning |
|---|---|
| `invalid_tool_input` | A search query parameter is invalid. |
| `query_too_long` | The query exceeds the maximum length. |
| `request_too_large` | The search request is too large, typically because of a long domain filter list. |

For `request_too_large`, start with the length of `allowed_domains` or `blocked_domains`. For the two query codes, find the `server_tool_use` block whose `id` equals the `tool_use_id` and read its `input.query`.

**Group 3: internal failure**

`unavailable` means that an internal error occurred.

**Outside this runbook.** A 400 `invalid_request_error` saying that web search is not enabled is an HTTP error, not one of these codes. It means an administrator disabled web search for the organization in the Claude Console.